**Q: My agent's context keeps filling up on long runs. I see memory, compaction and "clearing" mentioned for the Claude API. Aren't these three names for the same thing?**

They are three separate primitives, and each handles a different slice of the problem. The Claude Cookbook notebook on context engineering (published March 20, 2026) compares them for long-running agents:

- **Compaction** compresses conversational history into a summary.
- **Tool-result clearing** drops tool output that the agent can fetch again, while keeping the record that the call happened.
- **The memory tool** persists knowledge across sessions in external storage.

All three have first-party support in the Claude API. Which ones matter depends on where your agent's context growth actually comes from, so check whether the tokens are dialogue, tool output, or knowledge that needs to outlive the session.